**Adding BYOC numbers and updating a site's unassigned numbers**

Two Zoom Phone number tasks have resources of their own in the granular OAuth scopes. Changing the unassigned phone numbers of a site is an update action on `site_number`. Adding BYOC phone numbers is a write action whose resource is spelled `byo_carrier_number`. The Zoom plugin's scope reference in the anthropics/knowledge-work-plugins repository gives the resulting names as `phone:update:site_number` and `phone:write:byo_carrier_number`, followed by `:admin` or `:master`.

```
phone:update:site_number:master
phone:write:byo_carrier_number:admin
```